**Grafana contact points, mute timings and templates**

`/api/v1/provisioning/contact-points` lists or creates contact points, each having `uid`, `name`, `settings` and a `type` such as `slack`, `email`, `pagerduty` or `webhook`. `mute-timings` covers time windows where notifications are suppressed, and `templates` covers notification message templates. The grafana-api skill in `anthropics/claude-tag-plugins` gives these methods:

```
GET/POST   /api/v1/provisioning/contact-points
PUT/DELETE /api/v1/provisioning/contact-points/{uid}
GET/POST   /api/v1/provisioning/mute-timings
GET        /api/v1/provisioning/templates
PUT        /api/v1/provisioning/templates/{name}
```